A ski resort's ticketing site has outdated dependencies, and its developer wants an agent to work through them. His first attempt uploads individual source files one at a time, which gets tedious past the first dozen.

Claude Managed Agents can mount the whole GitHub repository instead. In the PHP SDK, `$client->beta->sessions->create` takes a `resources` argument, and an entry of type `github_repository` gives the session the repository to work in. The entry has three other keys: the repository `url`, a `mount_path` that says where it is mounted, and an `authorization_token` for GitHub. The agent and environment must already exist.

```php
$session = $client->beta->sessions->create(
    agent: $agent->id,
    environmentID: $environment->id,
    asyncTools: ['type' => 'enabled'],
    vaultIDs: [$vault->id], // holds the GitHub MCP credential
    resources: [
        [
            'type' => 'github_repository',
            'url' => 'https://github.com/org/repo',
            'mount_path' => '/workspace/repo',
            'authorization_token' => 'ghp_your_github_token',
        ],
    ],
);
```